Tobias hosts online music workshops. He opens a device-check page, plugs in his USB microphone, pairs his Bluetooth headphones, and finds that the page shows no devices. His virtual camera is missing too.

The page runs on the Zoom Probe SDK, where this problem appears as `requestMediaDevices` returning empty sets for mic, camera or speaker. Two of the checks in the Zoom plugin's troubleshooting guide, found in Anthropic's knowledge-work-plugins repository, fit his setup. External USB and Bluetooth devices should be connected before page load, and virtual device drivers should be installed and recognized by the browser.

Order matters for the first check: Tobias connected his hardware after the page had opened, so he should connect the microphone and headphones first and then load the page. For the virtual camera, he should confirm both parts of the second check, that the driver is installed and that his browser recognizes it.